A setup token is one way to have certificates created for the Claude Enterprise MCP tunnel stack; using your own CA is another. On Argo CD with a setup token, the setup component, which stores the certificates in a Secret, makes no API call after its first successful run. Later syncs of the Application therefore work without the token.